Before any scaffolding for a Claude Office add-in bootstrap endpoint is written, two questions get asked: is this a new handler or an edit to an existing one, and does it use Lambda, Cloud Function, Express, Python or another platform? Those questions apply only to someone building the endpoint; a person who simply wants to understand it gets answers from the spec instead. Sorting users into these two modes first is the opening instruction that Claude receives from the `/claude-for-msft-365-install:bootstrap` command in Anthropic's claude-for-msft-365-install plugin.